**C# behind a proxy that reads `X-Api-Key`**

Keeping the Claude API key in `X-Api-Key` takes two steps in version 13 of the C# `Anthropic` package, whose default is a bearer token in `Authorization`. First, block any credential that the environment variables `ANTHROPIC_API_KEY` and `ANTHROPIC_AUTH_TOKEN` would contribute, by assigning `null` to `ApiKey` and `AuthToken`. Second, add the header by hand through the `ExtraHeaders` dictionary of `ClientOptions`.

```csharp
var options = new ClientOptions
{
    ApiKey = null,
    AuthToken = null,
    ExtraHeaders = new Dictionary<string, string> { ["X-Api-Key"] = apiKey },
};
AnthropicClient client = new(options);
```